# How to compact a conversation from the Claude SDK tool runner

On-demand compaction is a beta Claude API feature in which Claude summarizes a conversation into one signed `compaction` block that replaces the summarized messages. The SDK tool runner can send the compaction request on your behalf.

**1. Create the runner with the beta.** Pass `compact-2026-09-04` yourself, since the runner doesn't add it. A compaction request without the header fails with a 400 saying the parameter `requires anthropic-beta: compact-2026-09-04`. Later requests that carry the block need it too; without it they fail with a 400 validation error that rejects `compaction` as a content block type and never mentions the header.

**2. Use one kind of compaction.** The runner builds the compaction request from its own parameters and omits `context_management`. While that field contains a compaction edit, the runner can't compact on demand.

**3. Check the task budget.** A task budget is sent unchanged. Leave `output_config.task_budget.remaining` unset, or the compaction request returns a 400.

**4. Call the method when you decide to compact.**

| SDK | Method |
| --- | --- |
| Python | `compact_before_next_turn()` |
| Ruby | `compact_before_next_turn` |
| TypeScript, Java, PHP | `compactBeforeNextTurn()` |
| C#, Go | `CompactBeforeNextTurn()` |

The runner waits until the current turn and its tool calls finish. It then sends the request and swaps its history for the returned message.

**5. Leave your output controls in place.** The API rejects `stop_sequences`, `output_config.format`, and a `tool_choice` of type `any` or `tool` on a compaction request. The runner drops them for that one call and restores them on later requests. If one of them still triggers a 400 on the compaction request, upgrade to the latest version of your SDK.